**`The last attempt reached the limit while still thinking`**

`The last attempt reached the limit while still thinking` is a Claude Code runtime message stating that the most recent attempt hit its limit before thinking had finished. The fix is to lower the effort level, which is a model setting in Claude Code. The direction matters: the level should go down, not up. The same recovery step holds in the Claude Code CLI, the Desktop app and cloud sessions, because all three wrap the same CLI.